**A client that must write its own summary**

Some harnesses shorten conversations themselves rather than relying on server-side compaction. With a model that has preserved thinking, such as Claude Sonnet 5.5, any thinking block replayed after rewritten history no longer matches its signature. The way around this is to replay none: condense the whole conversation into a single ordinary user message, add the user's new turn, and leave every older turn and thinking block behind. The Claude API's check then has no thinking to reject. This recommended client-side pattern is called simple compaction.